**Q: New to Claude Managed Agents. The SDK my agent uses inside its sandbox expects a token in an env var. Where should that secret live?**

Put it in a vault as an environment variable credential. Claude Managed Agents vaults gained this credential type on June 9, 2026. It securely injects secrets into the agent's sandbox, and it is meant for CLIs, SDKs and other services that authenticate through environment variables, which matches your case.

A related setting followed on June 30, 2026: `injection_location` controls whether the credential's value is substituted, at egress, into the agent's outbound request headers, the request body, or both.